An engineer's deployment job lost its connection halfway through linking a Claude Tag Bundle to several Slack channels. Marcus does not know which links went through, and he worries about what happens if he simply runs the whole job again.

Rerunning the attach calls is workable. In the Claude platform's beta organization API, attaching a Bundle to a Slack channel or workspace it is already attached to returns the existing Bundle Target, the object representing that attachment. The call is Attach Bundle:

```
POST /v1/organizations/claude_tag/bundles/{bundle_id}/targets
```

For channels that were attached before the failure, Marcus gets back the Bundle Target that is already there. For the rest, the call attaches the Bundle, provided each channel is already set up and is not a group direct message. He does not have to work out first which attachments succeeded.